Webhook delivery in Claude Managed Agents is a notification channel and does not serve as a durable log. An event is lost for good in three situations: no endpoint was subscribed to its type when it was emitted, the endpoint was disabled at that time, or the last of its delivery attempts failed. None of these events is sent later. Code that must observe every transition should reconcile by listing or fetching the resource. In the Python SDK a session is fetched like this:

```python
session = client.beta.sessions.retrieve(session_id)
```